An engineering manager at a logistics firm has a list of chores her team repeats in Claude Code: deploying, writing docs, running builds, switching between staging and production, and keeping past analysis results. She wants to know whether there are established shapes for packaging such chores as plugin commands.

The plugin-features reference of the command-development skill in Anthropic's plugin-dev plugin describes five Claude Code plugin command patterns, each with a stated use. Configuration-based commands suit work that needs consistent settings across invocations. Template-based generation is for standardized output. Multi-script workflows handle complex plugin workflows with multiple steps. Environment-aware commands behave differently per environment. Plugin data management covers commands that need persistent data storage. Each example in the reference locates plugin files through `${CLAUDE_PLUGIN_ROOT}`, the variable that resolves to the plugin directory's absolute path.